**Q: Once I've called `create_index` in Pinecone for my Claude agent's knowledge base, can I start using the index on the very next line?**

Wait for it to finish initializing first. The Claude Cookbook tutorial "Claude RAG agents with LangChain v1", published March 14, 2024, polled the index status once a second, then connected and inspected the index. In Python with `pinecone-client` 3.1.0, where `pc` is the `Pinecone` client:

```python
import time

index_name = "claude-3-rag"
while not pc.describe_index(index_name).status["ready"]:
    time.sleep(1)

index = pc.Index(index_name)
time.sleep(1)
index.describe_index_stats()
```

The loop exits when the status's `ready` value is true. `pc.Index(index_name)` returns the object that you use for upserts and queries. `describe_index_stats()` reports fields including `dimension` and `total_vector_count`, and the tutorial's displayed output showed 1024 and 20000 for those two.